**I'm about to build a Flutter app on the Zoom Video SDK. Is there a recommended order for doing things, start to finish?**

Yes. The Zoom plugin, a partner-built Claude plugin in Anthropic's knowledge-work-plugins GitHub repository, recommends a six-step lifecycle for Zoom Video SDK integrations in Flutter. It begins with initializing the SDK with `InitConfig`. Next, the app registers its event listeners and app state handlers, and only then joins the session with a signed token. Once joined, it starts the audio, video and share flows through helpers. The fifth step is handling participant and session events along with quality telemetry. The last step is to leave the session and run cleanup.